**Setup and onboarding compared: cold-start-interview and `/ramp`**

Two skills in the legal-clinic plugin of Anthropic's claude-for-legal repository deal with getting started, and they serve different people.

| | `/legal-clinic:cold-start-interview` | `/legal-clinic:ramp` |
|---|---|---|
| Intended for | The supervising professor | A new semester's students |
| Timing | One-time setup | The start of the semester |
| Job | Records the clinic's context in a practice profile | Onboards students to the clinic's procedures, tools and case-handling norms |

The interview does not onboard students; that job belongs to `/ramp`. The two meet at the end of setup, when the interview skill tells Claude to offer a `/ramp` preview that walks the professor through onboarding as if the professor were a new student. The skill also suggests that the professor make `/ramp` the first command they run, so that they see what their students will see. A third skill, `/legal-clinic:semester-handoff`, deals with student turnover by building per-case transition memos for the incoming cohort.

The interview has two further limits. First, it does not make supervision decisions. The supervision style is the professor's call, and the interview only asks and records it. Once the profile is written, Claude is to show the chosen style (formal queue, flags or lighter-touch), say what it means in practice and ask for confirmation. It then shows the practice-area templates table, which lists the documents `/draft` can start, and asks what is missing.

Second, it does not replace the clinic's existing case management. Where a clinic uses Clio, the plugin runs alongside it, and the skill notes that a Clio MCP integration remains an open question, referring readers to `.mcp.json`.